A university's finance office wants Claude spending split by grant number. The developer's current report only counts work done inside projects, so one-off chats and sessions end up in a large "unassigned" row that someone divides by hand.

The Usage and Cost Analytics API addressed this gap on December 16, 2026. It gained the ability to break down usage and cost by tag, such as a cost code, across projects and also across the chats and sessions outside them. A grant number used as a tag plays the same role as a cost code.

The developer includes chat and session tags in the report so that tagged activity outside projects counts toward its tag. The capability was released in beta for eligible Claude Enterprise organizations, so the university needs to be on Claude Enterprise and eligible.